Mei is a freelance developer setting up a job that updates dependencies in a client's repository. She has a sign-in token for her coding assistant stored as a repository secret but no API key, and every example she has read so far seems to expect the key.

The Claude Code Base Action can authenticate with an OAuth token instead of an Anthropic API key. The token goes into the `claude_code_oauth_token` input, and the README's example reads it from a secret named `CLAUDE_CODE_OAUTH_TOKEN`:

```yaml
- name: Run Claude Code with OAuth token
  uses: anthropics/claude-code-base-action@beta
  with:
    prompt: "Update dependencies"
    claude_args: '--allowedTools "Bash(git:*),Read,Glob,Grep"'
    claude_code_oauth_token: ${{ secrets.CLAUDE_CODE_OAUTH_TOKEN }}
```

In this step `claude_code_oauth_token` stands where `anthropic_api_key` would otherwise appear, so Mei can run the job with the credential she has.